Research reports have a fallback location in the Claude Compliance API. On a message returned by Get chat messages for a Claude Enterprise chat, the `artifacts` array lists versioned documents from the assistant, but a report from Claude's Research feature can be missing from it. When that happens, the report's text is in the `content` field of the message instead.